In the hallway, a clinic office manager hears a colleague promise to send the revised staff rota by Friday. It is a single small commitment, the kind that slips away by lunchtime, and she wants it recorded properly before she forgets.

The Unpaid Intern plugin on the Claude marketplace has a command for exactly one such item:

```
/capture
```

According to its listing, `/capture` logs one commitment with four details: owner, date, deliverable and source. For her case, the owner is the colleague, the date is Friday, the deliverable is the revised rota, and the source is the hallway conversation. Recording all four means the entry says who owes what, by when, and where the promise came from. For a whole meeting's worth of follow-ups, the same plugin offers `/debrief` instead.